**Recursive `rm` on a command substitution in Claude Code**

A command like the following deletes recursively, and its whole target comes from a command substitution:

```bash
rm -rf "$(cat target.txt)"
```

Claude Code applies a critical-path check to commands of this shape. To turn off that specific check while the remaining critical-path checks stay active, set `CLAUDE_CODE_DISABLE_SUBSTITUTION_RM_PROMPT` to `1` in Claude Code v2.1.281 or newer. Putting it in the `env` block of a settings file won't work; it has to be in the launching environment.